Adjusters at an insurer have been typing their region's billing code into the first message of every Claude chat, hoping that the internal spending tool can pick it up later. The developer of that tool wants a proper label that reports can count.

Chat and session tags supply that label, and an owner has to switch them on for each tag. On the tags page in claude.ai (claude.ai/admin-settings/tags), the owner sets the tag's **Chats and sessions** setting to either **Optional** or **Required**. From then on, members can tag a chat or session that isn't in a project, so each adjuster attaches the code as a tag value.

A Usage and Cost Analytics API report can count those tagged chats and Claude Code and Cowork sessions along with projects. The reports are in beta for eligible Claude Enterprise organizations.